**Textbook passage: losing thinking on purpose and by accident**

A conversation with Claude may contain `thinking` blocks, the reasoning recorded in assistant turns. Two quite different things can happen to the older ones: they can be cleared deliberately, or they can be invalidated as a side effect.

*Invalidation* is a hazard of client-side editing. When an application modifies an earlier turn itself, the thinking blocks in every later assistant turn can become invalid. Server-side context management avoids this on models with preserved thinking, where it never invalidates thinking blocks.

*Clearing* is the job of `clear_thinking_20251015`, a strategy in the Claude API's context editing beta (header `context-management-2025-06-27`). Its `keep` option accepts `"all"`, which retains every block and maximizes prompt cache hits, or `{type: "thinking_turns", value: N}` with N above 0, which retains the last N assistant turns' thinking. The choice depends on whether cache performance or room in the context window is the higher priority.

Clearing can also be more aggressive than intended. A request that lists the strategy with no `keep` receives `{type: "thinking_turns", value: 1}` whatever the model. On Claude Sonnet 4.6 and later, whose default without the strategy is to keep all prior thinking, that overrides the default. Leaving the strategy out entirely is what selects the per-model behavior.

What a value of 1 removes depends on the final message. If that user message holds nothing except `tool_result` blocks, the turn in progress continues and is the one turn whose thinking is kept. If it is any other user message, a new turn has begun, and all earlier assistant turns have their thinking cleared.